# How to use your own CA with an MCP tunnel on Docker Compose

In the "your own CA" option for a Claude Enterprise MCP tunnel, you supply the certificate authority (CA) and the stack's setup component reads it. If the tunnel already has a setup token, revoke it and check the tunnel's CAs first.

1. In a new, empty directory, create a CA for this tunnel only. Keep your company CA away from the deployment, because read access to `data/` exposes the CA key.

```bash
(umask 077; openssl req -x509 -newkey ec -pkeyopt ec_paramgen_curve:secp384r1 \
  -pkeyopt ec_param_enc:named_curve -nodes -sha384 -days 1825 -keyout ca.key -out ca.crt \
  -config <(printf '%s\n' '[req]' prompt=no distinguished_name=dn x509_extensions=ca \
    '[dn]' 'CN=MCP Tunnel CA' '[ca]' basicConstraints=critical,CA:TRUE,pathlen:0 \
    keyUsage=critical,keyCertSign,cRLSign subjectKeyIdentifier=hash))
```

2. Add the CA to the tunnel together with an Owner.
3. In `docker-compose.yaml`, replace the setup service's `--register-ca` line:

```yaml
      - --ca-dir=/data/own-ca
```

4. From the deployment directory, copy the files in and run setup.

```bash
sudo install -d -m 0700 -o 65532 -g 65532 data/own-ca &&
  sudo install -m 0400 -o 65532 -g 65532 /path/to/ca.crt /path/to/ca.key data/own-ca/ &&
  docker compose run --rm -T setup
```

5. Look for `init completed successfully` at the end of the log. Correct the setup error if it is absent.
6. Move the original `ca.key` into your secrets manager. The copy in `data/own-ca` stays, since setup reads it.

An existing CA made for this option can be reused if it is active on the tunnel and setup hasn't refused it. In that case skip steps 1 and 2, use its `ca.crt` and `ca.key`, and delete your working copy of the key afterward.

The CA is valid for 5 years. Replace it while more than 90 days remain.